**Two Claude for Legal plugins compared: regulatory-legal and law-student**

Anthropic's Claude for Legal repository includes a plugin for regulatory practice and another for law students. Each begins with a cold-start interview, and each has commands that leave a decision or a piece of work to a person.

| | regulatory-legal | law-student |
|---|---|---|
| First command | `/regulatory-legal:cold-start-interview` | `/law-student:cold-start-interview` |
| Interview covers | Watchlist, policy index, materiality | Classes, bar, learning style |
| Drafting | `/regulatory-legal:policy-redraft` | `/law-student:case-brief`, `/law-student:outline-builder` |

The interviews differ in subject. The regulatory one concerns what is watched, which policies exist and what counts as material, while the student one is an about-you interview.

On drafting, `/regulatory-legal:policy-redraft` marks up a policy to close a gap and delivers the result as a proposal for the policy owner's review. The student commands follow the student's own formats: `/law-student:case-brief` briefs a case in the preferred format, and `/law-student:outline-builder` builds or extends an outline.

For a student's own writing, the plugin evaluates. `/law-student:irac-practice` grades an essay in IRAC form (issue, rule, analysis, conclusion) on its structure, issues, rules and analysis. `/law-student:legal-writing` offers structural feedback and never rewrites.

The regulatory plugin also has commands for keeping track of work. `/regulatory-legal:matter-workspace` manages matter workspaces at the practice level, and `/regulatory-legal:comments` reviews the open comment periods and deadlines for NPRMs, or notices of proposed rulemaking.

Outputs of all Claude for Legal plugins are drafts for review and are not legal advice.